A museum's visitor Q&A app sends a long exhibit guide with every question to the Claude API. The developer runs the familiar prompt, which was exercised minutes earlier, and then a brand-new rewrite. The rewrite comes out slower and pricier, and he is ready to discard it.

He should first compare prompt cache hit rates. If the familiar prompt ran warm-cache, reading much of its input from the cache, while the rewrite ran cold, then the cost and latency gap is partly an artifact of run order. The check uses the cache-read tokens recorded per row from each response's `usage` block: work out the cache-read share for each variant and set them side by side. Where the shares differ materially, the comparison should be flagged as suspect instead of being used to choose a prompt.